The README for commerce-builder, the Claude Code plugin in Anthropic's anthropics/commerce-agents repository, assigns two things to the deployment: authentication, and the memory controls that a deployment owes its users. According to the README, the deployment wires both. It points to the file `docs/safety.md` in the same repository as the place that lists them.